A florist opens the itinerary that Claude made for her trip. The content is right, but the colors look ordinary and the pages seem half empty. She does not need to restyle the file by hand. In a follow-up prompt in the same conversation, she gives specific aesthetic instructions and asks Claude to push beyond its defaults, which yields more artistic output. For example:

"The color scheme feels generic. Choose something unique and aesthetically beautiful—design this like you're a creative director at a top branding agency—every choice should be intentional and elevated. Tighten the formatting to reduce white space and pack in more detail without losing readability."

That message names the problem, gives Claude a role to design from, and sets a limit on the tightening so the document stays readable.